A developer testing an early-access API feature sets a header by hand on a request made with the Anthropic SDK for TypeScript, and wonders whose value is sent if the SDK sets the same header. The order of merging decides it. According to the CLAUDE.md of the anthropic-sdk-typescript repository, `options.headers` is merged last, so an explicit `anthropic-beta` header from the caller wins.

He has a second question about the `parse` method: does he have to supply its beta value himself? He does not, because `parse` adds `structured-outputs-2025-12-15` itself. Both facts matter when he calls `parse` with custom headers. The method supplies that value on its own, and any `anthropic-beta` header that he puts in `options.headers` is still merged last and wins.